**My understanding is that the Cloudinary MCP server in the Claude marketplace can make, move and remove folders, and can also link assets to each other. Is that accurate?**

Yes, the tool list supports both points. In the Claude marketplace listing, the Cloudinary Asset Management MCP Server manages folders with three tools: `create-folder`, `move-folder` and `delete-folder`. A further folder-related tool, `search-folders`, covers searching them. Relations between assets are managed with a pair of tools, `create-asset-relations` and `delete-asset-relations`, one for creating relations and one for deleting them. These tools belong to a server that the listing describes as being for uploading, organizing, searching and transforming images, videos and files in Cloudinary.